**The `"none.invalid"` entry**

`"none.invalid"` is an entry for the egress allowlist `allowedEgressHosts` in Claude Desktop on third-party (3P) that matches no website. It's needed because the built-in browser, previewed pages, and MCP Apps follow only entries that aren't objects. With objects alone (supported from version 20.3155.0), they treat the list as unset, so it limits neither the sites Claude opens in the built-in browser nor what previewed pages load. To keep all of these closed, add the entry and leave `builtinBrowserAllowedDomains` empty:

```json
[
  { "host": "*", "tools": ["WebFetch"] },
  "none.invalid"
]
```